Connecting Claude Code to an Atlassian account through the Atlassian Teamwork Graph CLI plugin takes a step beyond installation. The user first installs the plugin, then connects and authenticates with the Atlassian account, and then tries natural-language prompts about Jira, Confluence or Bitbucket. The command that performs the connection and authentication step is this one:

```
/twg-setup
```